**Picker or prose: a comparison from the QuickDesign skill's confirmation rules**

In the anthropics/claude-plugins-community repository, the quickdesign plugin's QuickDesign skill gives Claude two ways of checking with the user around paid generation. The file `confirmation-rules.md` treats each as a real confirmation gate, remarking that "they're just different shapes."

| | `AskUserQuestion` tool | Plain prose pause |
|---|---|---|
| The skill's phrase | "forks in the road" | "open-ended review" |
| Suited to | A choice between alternatives | Material the user reads or views and responds to freely |
| Form | Short header, one question, 2-4 options with tradeoffs | Ordinary text |
| Example | Model picker, transition style | Plan summary, open-ended approval of an image edit |

The rules mark the edge of the left column with four exclusions. Claude should not call `AskUserQuestion` for open-ended approval that invites custom feedback, for yes/no questions lacking a meaningful tradeoff, for mid-flight progress updates, or for the Gate 1 plan summary.

Gate 1 is the plan summary that comes before any paid generation, and it illustrates the limit of a picker. The skill's sample summary includes these lines:

```
Script:      47 words → 24s total → 2 segments

Seg 1: 24 words / 12s — wide opener
Seg 2: 23 words / 12s — close reveal (reuse source ref, no edit)
```

The same sample also lists the type, model, references, style, voice continuity and estimated cost. According to the skill, the length is intentional: the user has to see all parameters together, which a 4-option subset cannot provide, so Gate 1 remains a long structured prose dump.